During server tests for the Claude Desktop older-servers change, a help desk specialist sees `REMOTE HOST IDENTIFICATION HAS CHANGED`. His habit is to delete the saved key and try again. The command was:

```bash
ssh -o "KexAlgorithms=-diffie-hellman-*,mlkem*,sntrup*" -o "HostKeyAlgorithms=-ssh-dss*,ssh-rsa*" -p 22 git.example.com
```

He should hold off. In this SSH check, used for Claude for Government and Claude Desktop on third-party (3P), the warning can appear after a host key is added to the server, but it can also mean that someone is intercepting the connection. He first needs to find out whether anybody recently added a host key. If nobody did, he doesn't remove or trust any keys, and he contacts the security team. If someone did, the fingerprint must be confirmed on the server itself, not over this connection, before the saved key is removed.